**Loud and silent failures when upgrading from 0.17.0 or earlier**

An upgrade of self-hosted Claude Managed Agents from release 0.17.0 or earlier tightens several security settings. Some problems announce themselves by blocking startup. Others leave the server running while a protection is missing, and an operator has to look for them.

*Problems that block startup.* The new release doesn't start when an identity provider's `issuer_url` begins with `http://`. The provider has to use HTTPS, although the quickstart's mock sign-in provider is exempt. Startup also fails when the server API key is still the sample value `<pick-a-strong-server-api-key>`, which is public knowledge. That key is replaced on the running release, at a time when no session is active, with the output of `openssl rand -hex 32`. Once the servers restart, a client that keeps sending the sample key receives a `401` error.

*A problem that is only partly caught.* Some providers, Google and GitHub Actions among them, use a single `issuer_url` for all their customers. Outsiders can obtain valid tokens from such a provider, which leaves your `roles` entries as the only barrier. The new release rejects some unsafe entries at startup but misses others, so a clean start doesn't prove that the entries are safe. The issuer entry needs to be changed to follow the rules for providers that other organizations share.

*A problem that stays silent.* Agent tokens get a new `sub` format. In a service that verifies those tokens, a deny rule written for the old format stops applying with no warning. Matching on `agent_id` avoids this, with `iss` added when the service trusts several issuers.